**Write access from the connected GitHub account**

Write access to a GitHub repository, held by the particular GitHub account that an admin connects to Claude, is what allows that repository to be put under review. An admin with three repositories in mind should confirm that the connected account can write to all three. This is the access requirement for the repository-adding step of Claude Code's Code Review setup in Organization settings > Claude Ship on claude.ai.